**Which tools need review when outsiders supply the prompt?**

For each tool of a Claude Managed Agents agent, ask whether you would let the person typing run it with nobody checking. The question matters under the `auto` policy, where the server evaluates each tool call. Anything you relay from an untrusted end user in a `user.message` event, or in the description of a `user.define_outcome` event, counts as your own intent, and it may persuade the server to allow a call. Every tool for which your answer is no belongs under the `always_ask` permission policy, which holds its calls for approval.